**Turning on nonprofit search for yourself**

Tom, a graduate student writing a thesis on arts funding, has been pasting foundation web pages into Claude one at a time. He has his own paid plan and would like Claude to look organizations up directly.

The Candid connector does that by linking Claude.ai to Candid's data on 1.9M+ nonprofits and foundations. An individual user enables it this way:

1. Navigate to Settings > Connectors.
2. Select Browse connectors.
3. Search for and select Candid.
4. Follow the instructions to enable it.

The connector is in beta and is available to all paid Claude plan users. Tom needs no separate Candid account for basic search, although some advanced features may ask for additional authentication. Organization owners on Team and Enterprise plans use Admin settings > Connectors instead.